An intellectual property team may need to answer an incoming cease-and-desist letter or send its own, issue or respond to a DMCA takedown, take a first pass at clearing a trademark, or triage freedom to operate for a product. The same team may have IP clauses to review in agreements, registrations and renewal dates to track, and open source licenses to check for compliance. Anthropic's claude-for-legal repository on GitHub gathers this work, across trademark, copyright, patent, trade secret and open source, into `ip-legal`, the IP Counsel Plugin.